**`src/lib/provision.ts` in the Research Desk solutions**

`src/lib/provision.ts` holds the finished code for TODOs 3 and 4 of The Research Desk, the Claude Managed Agents workshop in Anthropic's GitHub repository anthropics/cwc-workshops. TODOs are the numbered `TODO(workshop-N)` stubs that participants fill in themselves. The solution version of this file contains two things: the analyst coordinator and the `dispatch_analysts` tool.

| TODOs | File | Contents |
|---|---|---|
| 3, 4 | `src/lib/provision.ts` | analyst coordinator, `dispatch_analysts` tool |